A new hire on a fitness-coaching app creates a personal key, picks the broadest scope on offer, and runs the team's code unchanged. It works for everyone else, but on this machine each call to Claude fails at once:

```json
{
  "type": "error",
  "error": {
    "type": "invalid_request_error",
    "message": "This API key is not scoped to a workspace, so this request must include the anthropic-workspace-id header with the ID of the workspace to use. Add the header, or use an API key that is scoped to a workspace."
  },
  "request_id": "req_011CSHoEeqs5C35K2UUqR7Fy"
}
```

The Claude API returns this 400 error when a request uses a Developer API key scoped to the organization and omits the `anthropic-workspace-id` header. Such a key works in several workspaces, so each request has to name one. There are two fixes: send the header with the workspace's ID, or switch to a key scoped to one workspace, whose requests can leave the header out.